**Q: My Python agent on the Claude Agent SDK seems to pick up settings from my Claude Code setup. I never asked for that. Why?**

That is what happens when two fields are left unset. Since claude-agent-sdk 0.2, a `ClaudeAgentOptions` object without `setting_sources` and `permission_mode` loads your user and project Claude Code settings, and the CLI gets to choose the permission mode. To avoid both effects, give the two fields explicit values:

```python
from claude_agent_sdk import ClaudeAgentOptions

options = ClaudeAgentOptions(
    model="claude-sonnet-5-5",
    system_prompt="You approve or flag expense submissions.",
    setting_sources=[],
    permission_mode="default",
)
```

The empty list keeps the user and project settings out, and `"default"` fixes the permission mode in your own code. Repeat both lines on every options object you construct for an agent.